**Is the trailing underscore in `display_` a typo in our Ruby code for Claude thinking?**

Not if that line uses the typed class. In Ruby, the spelling depends on how you build the `thinking` parameter for the Claude Messages API. The typed Ruby class names the field `display_`, with the underscore. A plain hash uses the ordinary key `display:`, like this:

```ruby
thinking = {type: "adaptive", display: "summarized"}
```

Both spellings refer to one setting, which picks the text that thinking blocks hold: `"summarized"`, `"omitted"`, or the beta values `"updates"` and `"titles"`, each of which needs its own beta header. In either form, leave it out when the type is `"disabled"` or `"between_tools"`, because the API returns a 400 error for that pairing.